**Briefing leadership and the deal team on diligence findings**

An executive summary for leadership and a working summary for the team are the two forms in which the Corporate Legal plugin can present aggregated diligence findings, depending on who the audience is. A request such as "brief the deal team" calls for this kind of briefing. In the plugin's Claude marketplace listing, the component responsible for it is deal-team-summary.